The reason for a cache miss in the Claude Messages API is represented by one of six types. Among them are a type named for a changed model (`CacheMissModelChanged`), one named for a changed system (`CacheMissSystemChanged`) and one named for changed tools (`CacheMissToolsChanged`). These three account for half of the members, and the union that groups all six is called `CacheMissReason`.